**Glossary: budget and limit terms on Claude Platform**

**Task budget.** A token allowance for one task that the model can see and pace itself against. Among the budget controls, it is the one that lowers cost per task. It is a beta feature, and availability should be checked because not every current model supports it.

**Advisory.** The way a task budget operates: it guides the model and does not cut it off. A team therefore confirms on its own workload that the model stays within the figure.

**Starting size.** The first value to try for a task budget. Measure token spend per task with no budget in place, take the 99th percentile, and test larger or smaller values from that point.

**Floor.** The documented minimum for a task budget. A value beneath it is rejected. Very tight budgets carry a separate risk, since they can lead to refusal-like behavior.

**Set-once rule.** A task budget belongs on the task's first request and stays unchanged afterward. Altering it mid-task invalidates the prompt cache.

**Managed Agents session budget.** A hard dollar stop on a session. Its amount is given in cents, so "500" means $5. It limits how much a session can spend and does not make a task cheaper.

**Workspace spend limit.** The final backstop on a whole workspace. Like the session budget, it caps damage without saving per-task money. On the Default Workspace it can miss some usage, such as Managed Agents sessions.

**Organization spend limit.** The limit that covers the usage which the Default Workspace's spend limit can miss.